**Conversation events in Claude Enterprise audit logs**

`conversation_created`, `conversation_renamed` and `conversation_deleted` record that a conversation was created, renamed or deleted in a Claude Enterprise organization. All three use the entity type `chat_conversation`, a chat conversation with Claude that can be in a project or standalone, and all three were added on 2024-09-04. The title and content of chats aren't available in audit log exports; only their unique identifiers are exported. Audit logs are for Enterprise organizations only.